Priya's login shell on the shared build server was not the shell she actually worked in, and Claude Code's automatic detection went by the wrong one for her. She also had a file search command of her own that she preferred to the built-in suggestions after typing `@`. Claude Code 2.0.65, released December 11, 2025, added an option for each problem. The `CLAUDE_CODE_SHELL` environment variable overrides automatic shell detection, and it is useful when the login shell differs from the actual working shell, which was her case. The `fileSuggestion` setting allows custom `@` file search commands, so her preferred command could supply the file suggestions. One is an environment variable and the other is a Claude Code setting, so she configured them in different places.